**Anthropic-internal benchmarks: how to read the cost figures**

Anthropic's figures on balancing Claude cost and intelligence come from internal benchmarks. They are directional, showing which way a lever tends to move cost, and they are not guarantees. That applies to results such as about 40% lower cost from running at `low` effort and re-running failures at `high`. Developers on Claude Platform should measure each lever, from prompt caching to model choice, on their own workload.